**Three HubSpot Activity Types Compared: What `crm-autopilot` Writes**

HubSpot activities written by `crm-autopilot`, a skill in Anthropic's Small Business plugin, come in three types. Each type is tied to one of the skill's paths: the email path, the call path or the cleanup path.

| | Email engagement | Call engagement | Note |
|---|---|---|---|
| Type | `EMAIL` | `CALL` | `NOTE` |
| Path | Email path | Call path | Cleanup path |
| Heading field | `hs_email_subject` (thread subject) | `hs_call_title` (event title) | none listed |
| Body field | `hs_email_text` (summary, not the full thread) | `hs_call_body` (summary) | `hs_note_body` |
| `hs_timestamp` | Latest message time | Event start | none listed |
| Duration field | none listed | `hs_call_duration` (from the calendar) | none listed |

The email and call records have a similar shape. Both carry a heading, a summary and a timestamp, and both are associated with the contact or contacts and with the deal. They differ in what `hs_timestamp` means. For an email it marks the most recent message in the thread, and for a call it marks the moment the event started. Only the call record has a duration, which comes from the calendar.

A note serves another purpose. The cleanup path writes one, filling `hs_note_body`, when it flags something for future review that doesn't fit a field update.

These three types are the only activity types listed in the skill's reference file, `hubspot-fields.md`, which names everything in HubSpot that is in scope for the skill. The skill is told to use HubSpot's standard engagement vocabulary, and the file adds: "Do not invent custom activity types."